**`attachment` versus `attachments`: two similar names in the hillclimb schema**

Hillclimb state schema v2, the format of the `state.json` behind `report.html`, has a singular and a plural field whose types differ.

| | `attachment` | `attachments` |
|---|---|---|
| Found on | `RepResult` (one run of a case) | `Example` (a case) and `Turn` (a transcript entry) |
| Type | string | `Attachment[]` |
| Holds | relative path to a per-rep output screenshot | objects shaped `{ kind?, ref, alt? }` |

The singular field is one of several optional parts of a `RepResult`. Its neighbors are `explanation` (per-metric judge rationale), `model` (the producing model's id, read from the response), `perf` (numbers keyed by perf field id) and `transcript` (`Turn[]`).

An `Attachment` object is richer. Its `ref` can be a URL, a `data:` URI, or a path relative to the flow root. At build time, a path under 2 MB is inlined as `data:`, and a larger one turns into a download chip. If `kind` is left out, it is inferred from `ref`. The nine kinds display as follows:

- `image`, `svg`: inline
- `html`: sandboxed iframe that scrolls
- `pdf`: the browser's native viewer in a scrollable embed
- `json`, `text`, `code`: a `<pre>` block
- `file` (docx, pptx, anything else), `url`: a download/open chip

Whichever kind is used, the reader gets a Hide/Show toggle. One rep can use both fields:

```json
{
  "scores": { "layout": 7 },
  "attachment": "shots/page-03-r0.png",
  "transcript": [
    {
      "role": "assistant",
      "content": "Here is the page.",
      "attachments": [{ "kind": "html", "ref": "out/page-03.html" }]
    }
  ]
}
```